`reference/ad_copy.md` is the ad copy reference for the ad-manager skill in Anthropic's Small Business plugin, published in the anthropics/knowledge-work-plugins GitHub repository. It covers two jobs: writing ads that sound like the business owner and handing a visual off to Canva. Its first instruction to Claude is to read the shared voice profile, because the ads carry the owner's name and the owner's neighbors see them. The file holds that generic ad-speak in a local market is worse than running no ad.